Setting the autocompact window size or choosing the advisor's model doesn't require returning to the terminal when a Claude Code session is connected through Remote Control. On a phone or browser, type the size after the command, as in `/autocompact 500k`, which needs Claude Code v2.1.221 or later. The advisor is chosen with something like `/advisor opus` and disabled with `/advisor off`, starting in v2.1.260.